An agent in Claude Managed Agents currently can't use computer use or browser use client toolsets as agent tools; that product offers custom tools, MCP toolsets and a built-in agent toolset of its own. The toolsets belong to the Messages API. For computer use, the stable, header-free version that succeeds the beta `computer_20250124` and `computer_20251124` (still available on their listed models) is `computer_toolset_20260801`. For browser use, the first version is `browser_toolset_20260801`.